**Q: I've never set up Microsoft Foundry before. Is there anything to watch for when I pick the resource for Claude Security scans in CI?**

There are three things to watch. First, the Foundry resource and project that the Claude Security plugin's GitHub Action uses must be in a region that serves Claude, such as East US 2. Check the name and region yourself, because the portal can pick its own. Second, choose with access in mind, since the job's role can call every model in that resource. Third, if nothing else uses the resource's API keys, turn them off with `disableLocalAuth`.